Architectural decisions outweigh marker placement in Claude API prompt caching. There are three. The system prompt stays frozen, with no changing values in it. The tool set and the model stay the same throughout a conversation. Forks, which are side calls for summarization, compaction or sub-agents, reuse the parent's exact prefix. A developer settles these first and only afterward tunes where the `cache_control` markers, which set cache breakpoints, are placed.